**Choosing a MongoDB data path by what you need**

If the priority is keeping the database secret in your own backend and limiting a Claude Managed Agent to fixed queries, use a custom tool that your process handles host-side. The MongoDB Atlas recipe in the Claude Cookbook calls that Path A, treats it as the safest default, and recommends it whenever the choice is unclear. Direct access from the sandbox itself points to Path B, in-sandbox `pymongo`, which fits only a sandbox you host. Wanting the widest range of queries, and accepting a server to operate, leads to Path C, a self-hosted MongoDB MCP server.